**Machine learning and rational drug design: the view from the Garvan Institute**

Drug development has a low success rate. Professor Sarah Kummerfeld, Chief Scientific Officer of Australia's Garvan Institute of Medical Research, made this point in a customer Q&A with Anthropic: compared with the number of drugs in research and development, the percentage that get through every stage and reach the market is tiny. She saw two ways in which AI helps. It does a better job of screening hypotheses, so that researchers avoid spending a huge amount of lab time on things that are going nowhere, and it integrates many different data sets in ways that were not possible before.

Kummerfeld set this in a longer history, because machine learning has been used in the field for a long time. She had worked on protein structure prediction twenty-five years before the interview, when machine learning gave about 60% accuracy and her colleagues and she "thought we were doing pretty well." By her account, models have since improved to the point where a protein's structure can be predicted without doing an experiment.

That improvement supports her claim that rational drug design, meaning design guided by a specific hypothesis in place of extensive trial and error, is becoming a reality. She described two steps. Large language models can help identify a target, and protein structure prediction tools then allow researchers to design new antibodies. A team can therefore arrive at the lab with a very specific hypothesis.

Kummerfeld also credited Claude with making research more interdisciplinary. Research narrows quickly, often to a single gene, and she said Claude lets one person interrogate knowledge from many fields, including areas well outside that researcher's wheelhouse. This was not possible when a human expert had to be found for every field.